Regulars at a barbershop know how the owner talks. He would like help replying to customer reviews, but a reply that sounds like someone else would sit on his public page with his name under it.

The review-reputation skill in Anthropic's Small Business plugin deals with this before any writing begins. Its response-patterns reference tells Claude to read the plugin's shared voice profile, `shared/voice-profile.md`, before drafting a review response. From the reference file's own location, the path is written as:

```
../../../shared/voice-profile.md
```

The reasoning is that review replies go out under the owner's name, in public, permanently. The reference states that "A guessed voice is worse here than anywhere else in the plugin." For the barber, the order is fixed: Claude reads the voice profile first and drafts the reply afterward.